**New memory store or in-place update: dreaming in the C# SDK**

Dreaming became usable from the Anthropic C# SDK on 2026-07-16, with release 12.36.0. A later release, 12.41.0 on 2026-08-19, let the caller decide at creation time whether a dream updates its input memory store in place or produces a new memory store. That decision is expressed through `output_behavior` when the dream is created.